# How to prepare the dependency-map prompt from the Claude Code Migration Kit

These steps ready `prompts/01-dependency-map.md`, the Step 1 prompt of the Claude Code Migration Kit (repository anthropics/code-migration-kit-with-claude-code). The prompt lists no prerequisites and can be started right away. It has Claude build the dependency map, which orders the whole migration and supplies the work manifest and the rulebook's package map.

1. **Fill in `[your dependency mechanism]`.** State what the mapping script should parse in your code: imports, include directives or build files.
2. **Fill in `[crate / package / module]`.** Name the kind of boundary the target language uses to group files.
3. **Fill in `[reviewer model]`.** Take this value from the Model plan that was signed off at the feasibility gate.
4. **Pick a starter script.** The kit ships three that already implement the prompt's contract, and it advises adapting one instead of writing from scratch:

```
scripts/depmap_python.py
scripts/depmap_ts.mjs
scripts/depmap_c.py
```

5. **Confirm the scope.** The map covers in-repo files only. Code that is third-party, vendored or generated is neither an edge nor a miss.
6. **Expect a small trial first.** The prompt calls for running the script on five files and checking the output by hand before the full run.
7. **Keep the script quick and tracked.** It will be re-run constantly, so speed matters. It gets committed, and the map is written to a known path.

The kit's README describes the repository as reference code that is not actively maintained, with issues and pull requests unmonitored.